**Quick one: at what point in the stream does the `tool_use` block for a strict tool begin?**

It begins when the call's first input is ready. A strict tool is a Claude API tool with `strict: true` in its definition, which makes its inputs follow the `input_schema` you supply. Its streamed input can come one parameter at a time or all together at the end of the call, the latter in requests with a JSON output format or under Inference hooks, for example. Either way, the `tool_use` block opens once there is input ready to send. A block that has started can still end unfinished, so its start is no signal to run the tool.